The **Cost** view of the **Desktop usage** page shows the estimated cost of Claude Desktop usage in US dollars for a third-party (Desktop 3P) deployment. An administrator reaches it by switching the page from **Tokens** to **Cost**, which applies when the chosen period's usage reports include cost estimates. Clicking a member's row narrows the page to that member's usage, and in that single-member state the page doesn't show cost.